**Q: I've got the Verifiable React app from anthropics/cwc-workshops installed and I'd love to see an agent actually use it. What's a good first exercise?**

The README suggests starting the app with `bun run dev` and giving an AI agent, or Playwright, this instruction: open `/verify`, run `window.__verify.manifest()`, pick a unit (a registered component or feature), navigate to its route, and confirm the verdict:

```js
window.__verify.current().verdict === 'PASS'
```

Next, break something. Its example is removing the `data-verify-total` attribute from `TodoApp.tsx`. The `dom-contract` and `counts-add-up` checks then fail with a precise diagnosis, and the failure appears in three places: the dashboard, the output of `bun run verify`, and the agent API at `window.__verify`.